**Q: Productive connector for Claude: can it manage tasks, or only list them?**

It can create and update them. Under project management, the Claude marketplace listing for Productive, the agency management platform, says the connector can create and update projects, tasks and subtasks. The details it can handle include assignees, due dates, statuses and dependencies. In practice you could ask Claude to create a task with an assignee and a due date, add a subtask, change a status or set a dependency. According to the listing, Claude does this on live data and with the same permissions that you have in the Productive app.